# Quantium and the "ALL IN on AI" Strategy

Quantium is a data analytics and AI consulting company based in the Asia Pacific region. Anthropic's customer case study calls it a global leader in that field and describes how it uses Claude, Anthropic's AI model, to power company-wide AI adoption for its 1200+ team members.

The organizing idea behind that adoption is a strategy named "ALL IN on AI," which Quantium launched in the year before the case study appeared. It is a company-wide commitment to put AI at the center of everything Quantium does. Building AI into products and solutions is only part of it. The strategy also calls for every team member to use AI daily, for staff to be trained to get the most out of AI, and for clear goals to be set for AI adoption.

Adam Driussi, Quantium's Co-founder and CEO, placed the strategy in a longer history. By his account, the company had used AI to extract real value from data for over two decades. When generative AI emerged, he said, Quantium recognized that it would completely reshape how businesses operate and make decisions, and so it embedded AI into every role. In his words: "It's not a separate initiative; it's how we work."

Two headline figures in the case study show how far this had gone. The share of team members using AI daily in their work stood at 89%, measured against a goal of daily use by everyone. Complex client proposals, which had taken weeks, took hours with Claude.